**Prompt caching and context window size**

Prompt caching on the Claude API reuses tokens from earlier turns instead of reprocessing them, but it does not make an agent's context window smaller. The Claude Cookbook's unmanaged agent-loop example (August 9, 2026) showed this: a claims ledger of about 135K tokens was written to the cache once, on turn 2, and every turn after that still read roughly 148K to 153K tokens from the cache. Cached tokens remain part of the context for each request.